**Asking Claude for a plan with thinking mode**

Getting Claude to make a plan with thinking mode in Claude Code became a matter of wording on April 2, 2025, when users could request it just by saying a keyword. Three phrases were announced for the purpose in version 0.2.44: "think", then "think harder", or even "ultrathink".